Whether guidance was raised, maintained or lowered is one item Claude is asked to cover in an earnings update, alongside updated forward estimates, trends in gross, operating and net margins, and a split of revenue by segment and geography. Together these items form the stage called "Key Metrics Analysis" in the earnings command of the equity-research vertical plugin, in Anthropic's GitHub repository anthropics/financial-services.